A risk officer is handed a trade idea that earns steady income from a currency pair. His worry is how sharply the exchange rate could move, and what the options market is pricing for that.

The `/analyze-fx-carry` command in the partner-built LSEG Financial Analytics Plugin, part of the GitHub repository anthropics/financial-services, has a step to assess volatility risk. It tells Claude to call `fx_vol_surface` for the pair and extract three numbers from the volatility surface: the ATM (at-the-money) vol at the target tenor, the 25-delta risk reversal and the 25-delta butterfly. The target tenor is 3M unless the user sets another. The ATM implied vol feeds the carry-to-vol ratio computed in the same step, and the final report includes a vol surface snapshot.